After executing a click or a keystroke for Claude during computer use on the Claude API, there is no need to send a picture back: `OK` will do. Images are required for just two member tools of `computer_toolset_20260801`, namely `screenshot` and `zoom`. If Claude made three calls in a turn, the following `user` message holds three `tool_result` blocks, each repeating `"toolset_name": "computer"`.